Qlane is a plugin listed in the Claude marketplace. Its listing describes it as "AI QA that runs your app in a browser on every pull request," where QA stands for quality assurance, the testing of software for defects. According to the listing, a developer using the plugin can do three things: set up a test target, read what Qlane found on a pull request, and plan tests for a local diff, meaning the code changes on the developer's own machine.